A code-migration service splits a large repository into thousands of small jobs, each with exact instructions such as "rename this import and update its callers." A helper agent handles each job. The developer wants those helpers quick, yet worries that a lighter setting will write poor code.

Claude Fable 5.2 at `low` effort fits this design. Effort governs how much the model thinks and how many tokens it uses, and `low` suits well-specified tasks, quick back-and-forth, and high-volume workloads such as intelligent, fast subagents. On coding evaluations, Claude Fable 5.2 beats past models at `low`. In Anthropic's testing, its score came close to what Claude Fable 5.1 reached at higher effort.

The developer sets `effort` to `low` for the subagents and checks results against the service's evals. Since Claude Fable 5.2 is more likely to stop early at lower levels, their system prompt should also tell them to finish the whole task.